**Preflight checklist before adding `speed="fast"` to a Claude request**

Run through these checks before merging a change that opts a Messages API call into fast mode.

- [ ] **The cost is accepted.** Fast mode yields up to 2.5x more output tokens per second than standard speed, and it carries premium pricing. Each request opts in by setting the speed.
- [ ] **The model has fast mode on the target platform.** The feature exists on the Claude API, Microsoft Foundry and both variants of Claude Models on Google Cloud (Anthropic managed and Google managed), but status depends on the model and the platform. Microsoft Foundry works differently: requests go to a deployment of a `-fast` model and omit `speed`.
- [ ] **The beta header question is settled.** Some models also require `fast-mode-2026-02-01` in Messages API requests.
- [ ] **The usage tier qualifies.** Start, Build and Scale organizations have a default fast mode rate limit for Claude Opus 5.5, Claude Fable 5.2 and Claude Mythos 5.2, and they need not request access. An organization in the Evaluation tier can use fast mode with these models after moving to Start, Build or Scale.

With the boxes ticked, the change in the Python SDK is a single keyword argument on `client.messages.create`:

```python
client = anthropic.Anthropic()

response = client.messages.create(
    model="claude-opus-5-5",
    max_tokens=4096,
    speed="fast",
    messages=[
        {"role": "user", "content": "Write unit tests for this date parser"}
    ],
)

for block in response.content:
    if block.type == "text":
        print(block.text)
```

The loop checks each block of `response.content` and prints those whose `type` is `"text"`.